**Worked example: what the StockPilot supplier score rewards**

In Anthropic's StockPilot workshop, the `supplier-selection` skill ranks the candidate suppliers for a SKU (a product identifier) with one weighted formula:

```
score = 0.5 × (1 − norm_price) + 0.3 × (1 − norm_lead_time) + 0.2 × reliability
```

The terms `norm_price` and `norm_lead_time` come from min-max normalization across the candidates. The cheapest candidate gets a `norm_price` of 0 and the most expensive gets 1, and lead time is scaled in the same way, so 0 is always best. Reliability needs no rescaling because it is already on [0,1], where higher is better.

Take two hypothetical candidates with equal reliability of 0.9. Candidate A is cheaper but slower, and candidate B is more expensive but faster.

- A has `norm_price` 0 and `norm_lead_time` 1, so it scores 0.5 + 0 + 0.18 = 0.68.
- B has `norm_price` 1 and `norm_lead_time` 0, so it scores 0 + 0.3 + 0.18 = 0.48.

A has the highest score and is the pick, unless a supplier-specific override applied afterward changes it, or the order is flagged expedite, in which case the score is ignored.

Had the scores been equal, the skill would settle the tie in a fixed order: lowest `unit_price` first, then lowest `lead_time_days`, and finally alphabetical `supplier_id`.

Claude reports the choice as a JSON object with four fields. The skill illustrates the shape as follows:

```json
{"supplier_id": "SUP-03", "unit_price": 21.40, "lead_time_days": 7, "score": 0.81}
```

The `supplier_id` in that object is the one that goes into the purchase order.